A SQL tuning agent on Claude Fable 5.1 rules out several indexes while reasoning, without mentioning them in its replies. Since the team supplied its own recap prompt, the agent has been proposing those indexes again after long sessions are condensed.

The cause is a side effect of custom `instructions` in threshold compaction, the beta Claude Messages API feature set by a `compact_20260112` edit (header `compact-2026-01-12`). With a custom prompt, certain models summarize from the visible conversation alone, so anything present only in earlier thinking blocks never reaches the summary. The affected models are Claude Fable 5.1 and 5.2, Claude Mythos 5.1 and 5.2, Claude Opus 5.5 and 5.6, Claude Sonnet 5.5 and 5.6, and Claude Haiku 5.5.

When such details must survive, the default prompt should stay, which means dropping `instructions`:

```json
{"type": "compact_20260112"}
```